A Monday-morning digest agent on Claude Managed Agents needs its timing and its opening message fixed at setup time. The timing is the `schedule` field in YAML frontmatter, next to `async_tools` and the rest of the create body. The opening message is either the Markdown body, delivered as a `user.message`, or, for an Outcome kickoff, frontmatter `initial_events` with the body left blank, but not both. Agent and environment are referenced by path (an `env_...` ID for a reused environment). All of this sits in `deployments/<name>.md`, the beta deployment definition that is passed to the same `ant apply` run as those files.